**Ctrl+C and `claude --resume` for a frozen Claude Code session**

Ctrl+C is the first thing to press when Claude Code hangs or freezes, since it attempts to cancel the current operation. If Claude Code still does not respond, you may need to close the terminal and start again. The session can be picked back up afterward by running this command from the same directory you were working in:

```bash
claude --resume
```